Comparator agents are a skill-creator feature that Anthropic added in March 2026 for A/B comparisons of Agent Skills. They can compare two versions of a skill, or a skill against no skill at all. The agents judge the outputs without knowing which is which, so an author can tell whether a change actually helped.